The `xlsx` skill in the Excel demo of Anthropic's claude-agent-sdk-demos repository assigns four text colors for financial models and calls them industry-standard conventions. Blue (RGB 0,0,255) is for hardcoded inputs and numbers users will change for scenarios. Black (0,0,0) is for all formulas and calculations. Green (0,128,0) marks links that pull from other worksheets in the same workbook, and red (255,0,0) marks external links to other files. These colors apply unless the user or an existing template states otherwise.